`response.model` in the Anthropic Python SDK names the model that produced a Claude API response. It matters after a manual refusal retry, where your code resends a declined request to a second model. Once the second model answers, store this value with the conversation and use it for later turns. If `claude-haiku-5-5` declined and `claude-sonnet-5-5` answered, the conversation continues on `claude-sonnet-5-5`.

```python
# Store the model with the conversation, and use it for later turns
print(response.model, response.stop_reason)
```